`APIStatusException`, in the `\Anthropic\Core\Exceptions` namespace of the official Anthropic PHP SDK, is the exception to catch when code needs to sort failed Claude API calls by kind. Its `->type` property exists for programmatic error classification. Wrap the `messages->create` call in a `try` block and read the property inside `catch`:

```php
try {
    $client->messages->create(
        model: 'claude-opus-5-6',
        maxTokens: 16000,
        messages: [['role' => 'user', 'content' => 'Name three rivers in Spain.']],
    );
} catch (\Anthropic\Core\Exceptions\APIStatusException $e) {
    echo $e->type?->value;
}
```

The printed value is an error type string, for example `"rate_limit_error"`.